External Storage is a storage bucket that an organization owns and has registered for that role. The Claude Compliance API records the registration as `org_external_storage_created`. It records `org_external_storage_activated` when the organization activates its External Storage after the storage has passed verification, and `org_external_storage_deleted` when the organization deletes its External Storage. `GET /v1/compliance/activities` lists these activities.